**`retry-after` and the retry rules for project tags**

The `retry-after` header gives the number of seconds to wait after a `429` error from the Claude Admin API's project tags endpoints (beta); resend the request once that time has passed. A `503` error is handled by sending the request again. If the `503` answered a `POST` request, the change might already be in place, and a repeat leaves the same result.